A brewery's quality dashboard shows a pH reading under the heading for a tank temperature check. The code behind it reads a tool call from the event stream and treats the next event as that call's answer. This worked until the brewery turned on async tools in Claude Managed Agents (in beta, header `managed-agents-2026-04-01`), a session setting that lets the agent keep working and replying while calls run.

In such a session, other events can come between a call's event and its result event. One possible order looks like this, where `E1` is the ID of the call's event:

```text
agent.custom_tool_use      E1
session.status_idle        requires_action, event_ids: [E1]
session.status_running
user.message
agent.message
session.status_idle        requires_action, event_ids: [E1]
session.status_running
user.custom_tool_result    E1
```

Position on the stream identifies nothing, and other orders are also correct. The dashboard has to match each result to its call by ID.